**Same-environment flip rate and the keep gate**

The same-environment flip rate describes how often eval results change between runs when neither the code nor the environment differs. In hill-climbing a Claude-powered app, re-running a no-change control (a run without the candidate change) yields an estimate of this rate for free. The estimate marks a noise floor. The keep gate, which is the threshold a candidate change must clear to be retained, should not be set inside that floor.